**`crossSessionInbound` before Claude Code v2.1.361**

`crossSessionInbound` sets whether a Claude Code session accepts, holds, or refuses messages from other sessions. Before v2.1.361, a `hold` or `refuse` written in the project file `.claude/settings.json` could not be overridden by any other source to let more messages through. From v2.1.361, that project value gives way when the key is set by the `--settings` flag, an untracked `.claude/settings.local.json`, or managed settings other than the user-writable Windows HKCU registry.